A code-migration agent plans its work on an Opus model and then hands the conversation to a Sonnet model for the edits. With Claude Opus 5.5 planning and Claude Sonnet 5.5 editing, the developer has been pasting in a handwritten recap, because the planner's reasoning didn't survive the handoff.

Claude Sonnet 5.6 suits this design. It can read thinking blocks, the reasoning portions of earlier responses, written by Claude Opus 5.5 and by Claude Opus 5. Claude Sonnet 5.5 is unable to read blocks from either of those models.

The starting model decides the outcome. Reasoning is kept when a conversation arrives at Claude Sonnet 5.6 from Claude Opus 5.5, Claude Opus 5 or Claude Sonnet 5.5. It is not kept when the conversation arrives from Claude Opus 5.6, so a planner running on that model would lose its reasoning at the handoff.